**Holding keys during a click in browser use**

To keep Ctrl and Shift pressed while clicking on a webpage, Claude passes the chord `"ctrl+shift"` along with the click; a lone `"shift"` works the same way. The Claude API's browser use tool (`browser_toolset_20260801`, run by your application) carries this chord in an optional parameter named `modifiers`. Five members accept it: `left_click`, `right_click`, `middle_click`, `double_click` and `triple_click`. All five aim at a `target: Target`, so the click can land on a coordinate or on a referenced element, and all take an optional `tab_id`. For highlighting a line or paragraph, `triple_click` typically does it.